Key dependence is the state an organization webhook endpoint (Claude API, beta) enters as soon as your customer-managed encryption key encrypts any one of its values: the `name`, the `description`, or the signing secret. From then on, the endpoint needs that key to function. During any period when Anthropic can't use the key, the deliveries and requests that require it fail, and the failing requests usually come back as a `500` error.